The path A customer document in Claude for Manufacturing's quote-build skill, the budgetary estimate for a line with text specifications and no drawing, says nothing about how the price was estimated. It excludes "ROM", "rough order of magnitude", and any mention of text specs, path, model, hours or basis. The outbound check rejects these terms in the `=== CUSTOMER QUOTE — SENDABLE ===` block as it does any other basis label.